Tomás, a marketing coordinator on Claude's Team plan, has copied a long list of remembered details from his previous AI assistant and is looking for the place in Claude to put it.

That place is Claude's memory import flow, available on the web and Claude Desktop. In the new memory experience (shown by Settings > Memory, or a "Generate memory from chats" setting), he goes to Settings > Your Claude and selects "Import." If his account has the older Settings layout, he goes to Settings > Memory and selects "Import" there.

The flow displays two things: Anthropic's recommended prompt for exporting memory from another AI service, and a text box for pasting the results. Since Tomás already has his export, he pastes it into the box and clicks "Add to memory." Imports are experimental and may not always be incorporated.